**An ask-first rule that looks like a flat refusal**

A newsroom's tools developer is compiling a report of hosts that Claude can't reach. An admin tells him one rule is set to require approval, but his export lists it as blocked, with nothing about approval.

The export is accurate to what the Claude Tag API (beta, Claude Enterprise organizations only) returns. The rule is a domain entry in a Bundle. An entry that requires approval appears as a block entry and refuses requests as a block entry does. Because the API can't set an approval requirement, the entry is also read-only. These two response fields look like this:

```json
{"action": {"type": "block"}, "read_only": true}
```

No field separates it from other read-only block entries, so his report can't identify approval entries from API data. It can group them as read-only blocks, which return `400` with `domain_read_only` on update or delete.